**Making an incident review useful for SLA credits and for leadership**

A discussion about service-level agreement (SLA) credits needs a concrete figure, and leadership pays attention to the voice of the customers who were affected. When Claude Cowork drafts an incident review, the prompt can secure both. Wording such as "quantify how many customers were impacted and for how long" produces the figure. Listing "direct customer quotes" among the things Claude should pull captures the customer voice, and this should be requested explicitly.